A command-line log analyzer written in Rust should send error excerpts to Claude Opus 4.6 on Amazon Bedrock's `bedrock-runtime` endpoint. The author's employer hands out tokens rather than AWS key pairs, and a first attempt left out the API version setting.

Anthropic's Rust SDK takes a bearer token through `.auth(...)` on the Bedrock client builder, next to the region:

```rust
use anthropic::{
    platforms::bedrock,
    types::messages::{MessageCreateParams, MessageParam},
};

#[tokio::main]
async fn main() -> anthropic::Result<()> {
    let client = bedrock::ClientBuilder::from_env()
        .auth(bedrock::Auth::ApiKey("your-bearer-token".into()))
        .region("us-west-2")
        .default_header("anthropic-version", "bedrock-2023-05-31")
        .build()?;

    let params = MessageCreateParams::builder()
        .model("us.anthropic.claude-opus-4-6-v1")
        .max_tokens(1024)
        .messages([MessageParam::user("Explain this error log.")])
        .build();
    let message = client.messages().create(params).await?;
    println!("{}", message.text());
    Ok(())
}
```

The `.default_header` line is required for models numbered 4.6 or lower, including `us.anthropic.claude-opus-4-6-v1`. Those models don't support API version `2026-10-21` on Bedrock, the latest SDK's default, and requests that send it can return a 400 error.